**How do I switch on automatic summarizing of long conversations in the Claude TypeScript SDK? Which flags does it take?**

The feature is compaction, which summarizes earlier context server-side once input tokens hit its trigger (default 150K). It is in beta and works on Fable / Mythos 5/5.1/5.2, Opus 4.6+, and Sonnet 4.6+. Call the beta namespace and set both `betas` and `context_management`:

```typescript
const response = await client.beta.messages.create({
  betas: ["compact-2026-01-12"],
  model: "claude-opus-5-6",
  max_tokens: 16000,
  messages,
  context_management: {
    edits: [{ type: "compact_20260112" }],
  },
});
```

Here `client` is `new Anthropic()` and `messages` is your `Anthropic.Beta.BetaMessageParam[]` history. Watch the two spellings: the beta name uses hyphens (`compact-2026-01-12`), while the edit type is `compact_20260112`, with an underscore and an unbroken date.